The RBAC (role-based access control) group default for Claude Code managed settings has its own path, `/v1/organizations/claude_code/managed_settings/rbac_group_default`, which contains no group ID. It is read with `GET` and changed with `POST`, and the result of both is `BetaClaudeCodeRbacGroupDefaultManagedSettings`. In the Anthropic Rust SDK, the beta methods for this are `retrieve(RbacGroupDefaultRetrieveParams)` and `update(RbacGroupDefaultUpdateParams)` on `client.beta().organization().claude_code().managed_settings().rbac_group_default()`.

```rust
// params: RbacGroupDefaultUpdateParams
client
    .beta()
    .organization()
    .claude_code()
    .managed_settings()
    .rbac_group_default()
    .update(params)
    .await
```